**How does Claude pick up my edited metadata?**

*Both OAuth metadata documents now carry tunnel hostnames (split metadata, Claude Enterprise MCP tunnel). Do I always have to recreate the connector?*

Not always. It depends on the state of the MCP server's connector:

- **No connector yet:** Have an Owner add it with **Tunnel OAuth configuration** off. That's the connector setting that holds the OAuth URLs as an alternative to editing the documents.
- **The connector has that setting on:** An Owner removes it and adds it back with the setting off. Members must connect again afterward.
- **Any other connector:** Leave it in place and wait 5 minutes, so that Claude rereads the metadata at the next sign-in.